While moving an application between versions of computer use on the Claude API, listing the old and new definitions side by side in one request is not an option. Each request has to pick a single form. The choice is between the earlier `computer_20251124` tool and the current computer toolset, `computer_toolset_20260801`, and the two cannot share a request even on Claude Opus 5, which accepts either.